You may find that a classic Claude project's "Share" menu opens and lets you change or remove existing access, but refuses new users or groups. This means an Owner has disabled project sharing, either for the whole Team or Enterprise organization or, on Enterprise plans only, for your role. Projects previously shared with users remain shared with them, though an organization-wide shutoff makes public projects private. The menu displays "Project sharing is turned off by your administrator", and your admin is the person to contact if you need to share.